Dispatchers at a bicycle courier firm fire short questions at an assistant during the lunch rush. The developer watches each request body grow, since every call carries everything said so far, and wonders whether the server could hold the history.

It can, with message threads, a beta feature of the Claude API. The API keeps the conversation, and each later Messages API request sends only the new messages. That suits rapid exchanges, but a thread is best-effort and doesn't last a whole shift. The developer should plan for expiry 5 minutes after the last response that the API stored, and the API deletes every thread no more than 1 hour after its last use. The dispatch console therefore keeps its own copy of the conversation. On a 404 error with `error.details.error_code` set to `thread_not_found`, it resends everything and starts a new thread.